Owen's MCP server runs queries in different regions. During testing he sends a request whose header names one region while the JSON body names another, and the server runs it without complaint.

The Model Context Protocol (MCP) Streamable HTTP transport, version 2026-07-28, forbids that. Any server that processes the message body MUST validate that header values match the corresponding body values, decoding them first if they use the `=?base64?...?=` form. A mismatch is a security risk, because a load balancer might route on the header while the server executes the body. If any validation fails, the server MUST answer with HTTP `400 Bad Request` and JSON-RPC error code `-32020`, named `HeaderMismatch`:

```json
{
  "jsonrpc": "2.0",
  "id": 1,
  "error": {
    "code": -32020,
    "message": "Header mismatch: Mcp-Name header value 'foo' does not match body value 'bar'"
  }
}
```

Owen adds this check for `Mcp-Param-Region` against the body's `region` argument.